# Walkthrough: getting Claude Code's `/ship` signed in to gitlab.com

Marco uses Claude Code v2.1.348, the minimum for hosts other than GitHub, and keeps a private project on gitlab.com. GitLab is one of the four hosts that `/ship` supports, next to GitHub, Bitbucket, and Azure DevOps, whether on a public host or a company's own server. What `/ship` calls a pull request appears in GitLab as a merge request. Marco isn't using a Claude API key, a cloud provider, a Claude apps gateway, or a HIPAA-ready organization, any of which would stop `/ship` from pushing for him.

His clone has two remotes. On GitLab, Bitbucket, and Azure DevOps, more than one remote means pushing a new branch by hand, so he does that first.

His remote uses SSH, which doesn't exempt him from signing in: HTTPS and SSH remotes alike need a saved sign-in, usually a token. When he types `/ship`, several outcomes are possible:

- **git already holds a sign-in that GitLab accepts.** `/ship` can commit, push, and open the merge request immediately.
- **He already uses the GitLab CLI, `glab`.** `/ship` can open the merge request with that sign-in.
- **A sign-in dialog appears.** He follows its steps.
- **`/ship` prints steps to create and save a token.** He follows them in a different terminal.

Marco gets the printed steps. In a second terminal he follows them, creating a personal access token with the `api` scope, which GitLab requires. He waits for Claude's review to finish and then types the same `/ship` command again.